`claude_insights_report_unarchived` is an activity type returned by the Claude Compliance API at `GET /v1/compliance/activities`. It records that an archived Smart Report, an aggregate analysis of organization usage, was restored to the organization's default report list. The restore is done by an organization admin or by the delegate who ran the report, a delegate being a member the organization allowed to run reports on a limited scope. The `report_id` field, such as "insr_01HX...", names the restored report.